Sign-in trouble, a disconnected connector, and workspace or access problems with the JuzPost tools all fall to a single skill in the JuzPost - Social Media Scheduler plugin for Claude. Connecting or reconnecting JuzPost, choosing the workspace and answering "what can JuzPost do" belong to that same skill. The plugin's Claude marketplace listing names it `setup`.